Marcus runs sessions across four repositories and opens `claude agents` to see them all. He would like them arranged by folder, and he wants his database migration session pinned.

That screen is Claude Code's agent view, and its shortcuts live in the `Agents` keybinding context, which requires v2.1.257 or later. Ctrl+S runs `agents:switchView`, which switches the session grouping between state and directory, so one press takes Marcus from grouping by state to grouping by directory. Ctrl+T runs `agents:togglePin`, which pins the selected session, or unpins it if it is already pinned.

Should he want another key for pinning, he runs `/keybindings` and adds an `Agents` block to `~/.claude/keybindings.json`:

```json
{
  "bindings": [
    {
      "context": "Agents",
      "bindings": { "meta+t": "agents:togglePin" }
    }
  ]
}
```